The head of a telecom's security operations center is hiring forty new analysts and wants each of them to use Claude for defensive work. Expecting a cap on seats, he has started drafting a rota so people can take turns on a handful of logins.

The rota is unnecessary. Defense Access in Anthropic's Cyber Verification Program has no default limit on the number of Approved Users, the people approved to use the grant. The rota would also break the program's Personal Access rule, which requires each Approved User to sign in as themselves and forbids shared sign-ins and seats. The absence of a default limit is specific to Defense Access. Red Team Access limits its Granted Workspace to 25 Approved Users, though a customer may request additional seats in writing.